Reimagine is the name Anthropic's guide "How to prepare for AI-driven code modernization projects" gives to a greenfield rebuild on a new architecture with modified behavior. It is the type to choose when the behavior needs to be changed alongside the code. The target, or end state, covers everything needed for a transform (a cross-stack rewrite with fixed behavior) plus a written behavioral spec for the new system. According to the guide, that spec should be detailed, written down and agreed with user groups.